**Q: Which tools come with the Adobe Journey Optimizer plugin for Claude? Exact names, please.**

The Adobe Journey Optimizer (AJO) listing in the Claude marketplace names seven tools. They are served by an AJO MCP server, which the listing says is in beta:

```
ajo_list_sandboxes
ajo_list_campaigns
ajo_get_campaign
ajo_list_journeys
ajo_get_journey
ajo_list_channel_configurations
ajo_get_loyalty_challenges
```

Every name begins with `ajo_`. Four of the seven are `list` tools, whose names refer to sandboxes, campaigns, journeys and channel configurations. The remaining three are `get` tools, whose names refer to a campaign, a journey and loyalty challenges. Campaigns and journeys are the only two subjects that appear in both a `list` name and a `get` name.